The status of structured outputs is stable. This feature, which makes Claude's response follow a JSON schema sent with the request, carries that status on each platform that supports it:

- Claude API
- Amazon Bedrock
- Amazon Bedrock (bedrock-runtime)
- Claude Platform on AWS
- Claude Models on Google Cloud (Anthropic managed)
- Claude Models on Google Cloud (Google managed)
- Microsoft Foundry

All seven are marked stable, and none is marked beta.